# Glossary: terms from the end of an MCP tunnel setup

The entries cover a Claude Enterprise MCP tunnel deployed on a Linux host with Docker Compose.

**Verification.** A test with one part in claude.ai and one part on the host. An organization member makes Claude call a tool through the tunnel's connector, and the engineer then reads the proxy's log to learn how the MCP server responded.

**Connector.** The custom connector that an Owner adds in claude.ai for each MCP server, with a URL such as `https://docs.abc123.tunnel.anthropic.com/mcp`.

**`mcp-proxy`.** The proxy service of the tunnel stack. Its `request completed` lines are the evidence for verification.

**`request_host`.** The field that identifies the line to read. Look for the connector's hostname in it.

**`status`.** The field that carries your MCP server's response. At the time of the test request, `200` and `202` mean that the tunnel works.

**Pre-sign-in `401`.** A normal entry from before the member signed in to the connector. It differs from a bad status on the tool call, where anything besides `200` or `202` calls for finding where the request failed.

**Another install.** A further deployment of a tunnel that already exists. It passes only when its own `mcp-proxy` log shows `request completed` with status `200` or `202`, so the test is repeated until that line appears.

**Cleanup.** Removal of the tunnel. It is reserved for the point when the tunnel isn't needed anymore.